A market-briefing product has Claude research a company with server tools and return a summary as JSON through structured outputs on the Claude API. One morning a response ends with `schema_enforcement_failed`, the stop reason that models later than Claude 5.5 can give when output doesn't match the schema. The developer assumes the request was malformed and starts rewriting it.

No rewrite is needed yet. The request is valid, so sending it again can succeed. After discarding the failed response, the application resends the request from its own code. If the conversation lives in a message thread, the resend goes in a new create request, and because the failed response can stay in the thread, a new thread without it is the place to start.

One side effect deserves planning: server tools might have run already during the failed attempt, and they can run again on the second one.